**Worked example: looking for a design agency with Clutch in Claude**

Suppose a small company needs an agency to redesign its website. The Clutch.co listing in the Claude marketplace is aimed at this kind of task: it brings discovery of B2B (business-to-business) service providers into Claude so that a user can find agencies, get quotes, and hire a trusted company for a project. The listing names five tools but gives no descriptions or parameters for them, so the pairing of tools with steps below is inferred from the names alone, and the order is only one possibility.

1. **Build a shortlist.** The name `recommend_service_providers` fits the opening request for candidate agencies.
2. **Look at each candidate.** `get_provider_info` matches the step of learning about a single provider. According to Clutch, every provider profile includes client reviews, verified ratings, pricing, services offered, and location.
3. **Read what clients said.** `get_service_provider_reviews` points to the feedback on a provider.
4. **Ask about cost.** `instant_vendor_quotes` lines up with the listing's promise that users can get quotes.
5. **Make contact.** `send_message_to_provider` suggests reaching out to the chosen agency.

The five profile details in step 2 answer different questions for the company. Services offered shows whether an agency does design work, pricing bears on the budget, location tells where the agency is, and the reviews and ratings reflect how it has been judged. Those five tool names are the complete set shown on the Clutch.co listing.